Compliance API responses are per-event records. In its Activity Feed, for example, a single `Activity` record has a `type` such as `claude_chat_created`, an `actor`, and a `created_at` timestamp. Anthropic built this level of detail for security, legal, and compliance teams. The Claude Enterprise Analytics API and the Claude Code Analytics API return aggregated usage and cost figures instead, so the two API families answer different questions.